The launch-your-agent skill for Claude Code calls Claude Managed Agents (CMA) primitives by their real names: Outcome, Deployment, Vault, Memory store and Evals. It says Outcome in place of "definition of done" and Deployment in place of "schedule", and gives each name a plain gloss on first use. Before building, the skill reads back a "CMA-shaped brief" made of a primitives table, a v1/v2 section and an eval table. The founder approves that brief via AskUserQuestion.